**Q: Why would the cloud metadata server matter for approvals? I run a self-hosted Claude Managed Agents worker on Google Cloud and assumed only Anthropic API keys were sensitive here.**

**A:** The worker's cloud credentials matter as well. With async tools in Managed Agents (beta, header `managed-agents-2026-04-01`), the agent's scripts can act with any credential that their calls can use. A script whose calls can use a self-hosted worker's Google Cloud or AWS credentials can confirm its own call, just as it could with a Developer API key or a Claude API access token. Run tool calls where they can't reach the worker's cloud credentials or the cloud metadata server.